**Q: When MCP SDK tiers were designed, did anyone look at simply giving each SDK a percentage, or tagging it with properties, or leaving things alone?**

All three alternatives appear in SEP-1730, the Model Context Protocol (MCP) proposal for SDK tiers created on 2025-10-29, and each was rejected:

- **Percentage-based scoring** was judged too granular and unable to capture qualitative aspects like support.
- **A properties-based system** was set aside because multiple overlapping properties could confuse users.
- **No formal system** was ruled out because the ad-hoc approach of the time created uncertainty for users.

Percentages did not vanish completely. SDKs still receive a percentage score from conformance tests, which feeds into the tier instead of replacing it. SEP-1730 is Final and preserved as a historical record of the accepted design.